**Encrypted bytes where Claude's reasoning was expected**

Sometimes an extended thinking response from Claude on Amazon Bedrock has no readable reasoning and shows an encrypted byte string under `reasoningContent` instead. This happens when Claude's thinking has been flagged by safety systems. The encryption hides the text from the developer only: sending the value back to Claude in a later conversation still preserves the context it carries. The field that holds this encrypted thinking is named `redactedContent`.